To turn a repeated job into a helper that everyone on a team can use in Claude Code, an engineer writes a Markdown file stating three things: what the helper is named, when it should be used, and which tools it is allowed to touch. That file defines a subagent, and it goes in `.claude/agents/`. The team shares it once the definition has been checked into Git.